**`chain_coverage.py` before a merge**

`chain_coverage.py` is a script in Anthropic's single-agent-loop-kit that lists chains, meaning sequences in which agents build on each other's output. The kit's merge step tells Claude to run it for both agents in the pair before changing anything:

```bash
python3 <skill folder>/scripts/chain_coverage.py <traces file> .claude/hillclimb/<flow> baseline --exclude <router> --agent <name>
```

Every chain in its output needs a baseline task that runs the whole chain and grades its end, as step 1 of the kit describes.